**Q: I'm an associate at a firm, and explaining our case theory takes me a while. Is the litigation-legal setup interview going to rush ahead if I only give half an answer?**

It is instructed not to. When a question needs more than a quick tap, the cold-start-interview skill of the litigation-legal plugin (anthropics/claude-for-legal on GitHub) tells Claude to say "This one needs a typed answer — I'll wait" and to hold the next question until you respond. The skill says this matters most in exactly your situation: the case-theory section of the firm-associate path, the branch of the interview for firm associates and paralegals who produce the work product. There Claude should not paraphrase a half-answer and push on.